Why declare every tool at the start when some are needed only later? With mid-conversation tool changes by reference, a Claude Messages API beta, the `tool_addition` and `tool_removal` blocks in a `role: "system"` message can name only tools that `tools` already declares. A tool wanted later can be declared with `defer_loading: true` and surfaced when its time comes. Referencing an undeclared name makes the request fail with a 400 error. On the Claude API, that error sets `error.details.error_code` to `tool_reference_unresolved`.